**Decision guide: matching a Zoom Webhooks symptom to its fix**

Three symptoms are covered by "Common Issues", the troubleshooting guide in the webhooks skill of the Zoom plugin, which sits in the partner-built folder of Anthropic's knowledge-work-plugins GitHub repository. Start from what the integration is doing wrong.

**Is the endpoint impossible to enable in Zoom Marketplace?** When validation fails at this point, the problem is URL validation. The endpoint has to implement the `endpoint.url_validation` response correctly, and a correct response includes both plainToken and encryptedToken. The guide points to `verification.md` for this case.

**Do requests end in a 401 or "Invalid signature"?** Signature verification is failing, and the guide gives three common causes to check against the code that computes the HMAC, the keyed hash used for the signature:

- The HMAC is being computed over a re-serialized body, whose whitespace or key order differs from what was sent.
- The wrong secret is in use, through a mix-up between the webhook secret and the OAuth secret.
- The `v0:{timestamp}:{body}` prefix is not included exactly.

**Is the same event being processed more than once?** This symptom belongs to the group that the guide calls timeouts, retries and duplicate events: Zoom retries the delivery, and the integration handles the event again. One of the fixes is to respond fast. The handler acknowledges the delivery as soon as possible and then enqueues the work, so that the response does not wait for processing to finish.